**Moving to the newest Opus, and our effort setting probably needs another look. Two separate jobs for Claude Code?**

One prompt handles both. The `migrate` subcommand of the `claude-api` skill, which ships with Claude Code, accepts the model move and the effort request together:

```text
/claude-api migrate this code base to the latest Claude Opus model and re-tune effort
```

Effort here means `output_config.effort`, and the skill recommends a starting point for the target model. Examples are the default `high` on Claude Opus 5, and `xhigh` for coding and agentic use cases on Claude Opus 4.8 and Claude Opus 4.7. The skill explains its edits and ends with a checklist to verify yourself, typically integration tests, length-control prompts, and new cost and rate limit baselines.